# Checklist: inspect a sample JWT before a workload ships

Before rolling out a service that authenticates to the Claude API with Workload Identity Federation, take one JWT from its identity provider and hold it against the registered issuer and the federation rule (the configuration that decides which tokens may be exchanged for an Anthropic access token). The same sequence is used to debug an exchange that has already failed.

With the token in `$JWT`, print its payload:

```bash
jq -rR 'split(".")[1] | gsub("-";"+") | gsub("_";"/") | @base64d | fromjson' <<< "$JWT"
```

The order of checks is `iss`, then `aud`, then `sub` with the rule's `claims` entries, then `exp`, `nbf` and `iat`, and finally whether Anthropic can obtain the issuer's public keys (the JWKS).

- [ ] **`iss` is identical to `issuer_url`.** Scheme, port and trailing slash all count. A token issued by `https://idp.example.com/` fails against a registration of `https://idp.example.com`, because one differing character is enough.
- [ ] **`aud` holds the rule's `audience` exactly.** If the claim is an array, one of its elements must be the exact value.
- [ ] **`sub` and the claims line up.** Compare `sub` with the rule's `subject_prefix`, and compare each key in the rule's `claims` map with the top-level claim of the same name.
- [ ] **The timestamps are valid now.** `exp` lies in the future, while `nbf` and `iat` lie in the past. Anthropic allows a 30-second skew window.
- [ ] **The host clock is right.** When the workload host's clock has drifted, Anthropic rejects a token that is correct in every other respect.
- [ ] **The keys are obtainable.** Finish by testing the key source configured in the issuer's `jwks` field.